**Q: Before hosting Agent Battle I figure I should go through setup myself, like an attendee would, and see my bot show up on the admin side. Is that the recommended test?**

It is. The presenter runbook for Agent Battle, the Minecraft workshop on Claude Managed Agents in Anthropic's `cwc-workshops` repository, tells the host to dry-run as a participant before the event. Use your own laptop, stay off any corporate VPN, and follow steps 1-4 of `README.md`. Two signs show that it worked: your setup reaches `▸ ready`, and your bot appears in the "Connected bots" table of the web admin panel on the event server. Expect both within about 2 minutes.